A request that deletes a memory through the Claude API can carry three optional headers, one each for a version, for betas and for a workspace ID. The version is a string sent as `anthropic-version`. The betas are an array of `AnthropicBeta` values sent as `anthropic-beta`. The workspace ID is a string sent as `anthropic-workspace-id`. These belong to the beta Delete a Memory endpoint for memory stores.